**Why would Terraform refuse to destroy an RBAC group I created with the Anthropic provider?**

The `anthropic_rbac_group` resource has one optional argument, `deletion_protection`, a Boolean that defaults to `true`. It controls whether Terraform refuses to destroy or replace the RBAC group. Both operations are covered because either one deletes the group.

Removing the group therefore takes two steps. First set the argument to `false` and apply that change:

```terraform
resource "anthropic_rbac_group" "example_rbac_group" {
  name                = "Engineering"
  deletion_protection = false
}
```

After that change has been applied, you can destroy or replace the group. If you never set the argument in the Anthropic Terraform provider, the default applies and the protection is on.